**Q: How many installs has Microsoft's Playwright plugin for Claude had?**

The Claude marketplace listing for the Playwright plugin, at claude.com/marketplace/plugins/playwright, showed 319,887 installs. That number is the count displayed in the listing's "Installs" field. The plugin that it refers to is Microsoft's browser automation and end-to-end testing MCP server, which enables Claude to interact with web pages, take screenshots, fill forms, click elements and perform automated browser testing workflows.